Priya reviews colleagues' work before it ships, and a teammate has handed her a Claude Code plugin whose commands and agents call an outside service. She wants a short list of what good practice looks like.

The plugin-dev toolkit's mcp-integration guide in `anthropics/claude-plugins-official` concludes that effective use of MCP (Model Context Protocol) tools requires six practices:

1. Understanding tool schemas via `/mcp`.
2. Pre-allowing tools in commands appropriately.
3. Handling errors gracefully.
4. Optimizing performance with batching and caching.
5. Providing good UX (user experience) with feedback and clear errors.
6. Testing thoroughly before deployment.

Pre-allowing means listing tools in a command's frontmatter, so Priya checks for entries like this one:

```markdown
---
description: Create a new Asana task
allowed-tools: [
  "mcp__plugin_asana_asana__asana_create_task"
]
---
```

She then reviews the plugin against the other five items.